`TextContent` is a type in the Model Context Protocol (MCP) schema, version 2026-07-28, that represents text provided to or from an LLM. Two of its fields are required: `type`, which is always the literal `"text"`, and `text`, a string with the text content of the message. Two more fields are optional: `annotations`, an `Annotations` object meant for the client, and `_meta`, a `MetaObject`.

```ts
interface TextContent {
  type: "text";
  text: string;
  annotations?: Annotations;
  _meta?: MetaObject;
}
```